**Q: All the tool output in Claude Code is overwhelming. Can I see just my prompt and the answer?**

Toggle the focus view with `/focus`. It shows only three things: your last prompt, a one-line summary of tool calls with edit diffstats, and the final response. Behavior depends on where you run it. In the terminal, `/focus` needs fullscreen rendering and remains in effect across sessions; set `viewMode` in settings to override it. From a Remote Control client, it lasts only for the current session and requires Claude Code v2.1.281 or later.